**Q: Minimal working example for Claude via Google Cloud in Python, using my gcloud login?**

Use `AnthropicGoogleCloud` from the Anthropic Python SDK, the client for Claude Models on Google Cloud (Anthropic managed). Install Google auth support with `pip install "anthropic[google_cloud]"`. Run `gcloud auth application-default login` first, which sets up Application Default Credentials, and then run this with your own project and workspace ID:

```python
from anthropic import AnthropicGoogleCloud

client = AnthropicGoogleCloud(
    project="your-gcp-project",
    location="us-central1",
    workspace_id="wrkspc_...",
)

message = client.messages.create(
    model="claude-haiku-5-5",
    max_tokens=1024,
    messages=[{"role": "user", "content": "Hello!"}],
)
for block in message.content:
    if block.type == "text":
        print(block.text)
```

The reply arrives as a list of content blocks, so the loop prints only those of type `"text"`. Keep `project` set with a plain user login, because the first request raises an error if no project can be resolved.